Grace, the IT lead at an architecture practice, hid Google Drive from the interns' role in Claude. One intern still sees it, and so does Grace when she checks from her own account.

On the Claude Enterprise plan, connector permissions decide which connected apps a custom role can use, and they apply only to members whose role is set to "Custom." Members with the User, Admin, or Owner role see every connector enabled for the organization, subject to the organization-wide tool policies set per connector. The intern still holds the User role, so the block on the custom role doesn't affect him. Changing his role to "Custom," with membership in a group assigned to the interns' role, brings him under it.

Grace's own view proves nothing about the block. Owners and Admins always see every connector so that they can configure it, regardless of any role's connector permissions.